`beta.messages.tool_runner()` is among the methods in the `anthropic` Python SDK 1.x that raise `TypeError` when given `temperature`, `top_p` or `top_k` as a keyword argument. The others are `messages.create()`, `messages.stream()`, `messages.parse()` and their `beta.messages` counterparts. These three sampling parameters left the 1.x signatures, and the standard fix in an upgrade from 0.x is to delete them from the call.

```python
# 0.x; TypeError on 1.x
runner = client.beta.messages.tool_runner(..., top_p=0.9)

# 1.x
runner = client.beta.messages.tool_runner(...)
```